**HTTP 412 on a Claude API work item heartbeat**

A mismatch between `expected_last_heartbeat` and the heartbeat stored on the server indicates that a different worker may be holding the work item's lease. The Claude API's beta Environments Work endpoints report this case with HTTP status 412, and the accompanying `details` field is an object of type `BetaHeartbeatPreconditionFailedErrorDetails`. The error code attached to this response is `heartbeat_precondition_failed`.